The Start, Build and Scale tiers came out of a consolidation of Claude API usage tiers on June 26, 2026. Most organizations moved to a higher tier in the change, and no organization ended up with lower rate limits than it had before. The Claude Console page at platform.claude.com/settings/limits showed an organization's tier along with its current limits.